The `/claude-api cost-optimize` workflow, which reduces Claude API cost per completed task, is interactive by design. It is not expected to finish its audit in one shot. When context for a cost lever is missing, or when a step would spend real money, the workflow works the matter through with the user rather than assuming an answer. This sets it apart from the `prompt-audit` subcommand, which audits only prompts, skills and tool descriptions.